**A deny that arrives too late**

A tool call in Claude Code can go unblocked even though a hook's background process eventually printed a deny. The deny was missed because it came after Claude Code had stopped reading. For a non-async command hook, reading ends soon after the hook's own process exits, whatever its background jobs print later. Two habits avoid the problem: output the decision before launching anything in the background, and redirect the stdout and stderr of whatever you launch.